AllTrails is an outdoor exploration platform with a plugin in the Claude marketplace. Its listing there says that AllTrails "helps you discover new places and connect with the outdoors." The range of outings that the listing names runs from local walks at one end to bucket-list adventures at the other, so the stated scope covers nearby outings as well as more ambitious ones.